A Python developer on a fitness coaching app wants gym chains to cover their own Claude usage, and she needs the random secrets for the approval step. Linked billing, a beta feature of the Claude API, uses PKCE: the back end keeps a secret code verifier and sends a challenge derived from it. The standard library builds all the values:

```python
import base64
import hashlib
import secrets

state = secrets.token_urlsafe(32)
code_verifier = secrets.token_urlsafe(64)
digest = hashlib.sha256(code_verifier.encode()).digest()
code_challenge = base64.urlsafe_b64encode(digest).rstrip(b"=").decode()
```

The challenge is the SHA-256 digest of the verifier, encoded as URL-safe base64 with trailing `=` characters removed. She sends `state` and `code_challenge` in the pushed authorization request to `https://auth.claude.com/v1/oauth/par`, with `code_challenge_method` set to `S256`. Her back end stores `state` and `code_verifier`, and sends the verifier later in the code exchange.